**Will the clear dialog warn me that a comment is about to be deleted?**

Only sometimes. On the Security posture page in claude.ai, the confirmation for clearing an attestation usually follows the refusal message you got:

- If your organization cannot see the comment, the confirmation says nothing about it.
- If a comment could not be loaded, the confirmation adds "Clearing also deletes any comment that couldn't be loaded." For an accepted risk on an automatic or information-only control, it says "reason."

Either way, clearing deletes the comment irreversibly.

One exception exists: an Accepted risk or Failed attestation on an automatic control, noted as not in effect because the control's check passes. Its confirmation is independent of the message and says that any saved comment (or reason) will be deleted and that clearing cannot be undone.